Top products, spend by retailer, monthly trends, average order value and repeat buyers are all things a brand can ask Claude about once its shared retail purchase data is connected. More broadly, questions can cover purchases, items, brands, retailers and connections. This ability comes from Subtotal: For Brands, the Claude marketplace plugin for the verified purchase history that consumers share with a brand through Subtotal.